**Q: Allowlist or denylist for MCP tools in the Claude API: how do the two configs actually differ?**

They begin from opposite baselines. Both are written in the `mcp_toolset`, the `tools` entry that configures a server's tools for the MCP connector (beta) in the Messages API.

An allowlist starts with everything off through `default_config` and switches chosen tools on in `configs`:

```json
{"type": "mcp_toolset", "mcp_server_name": "google-calendar-mcp", "default_config": {"enabled": false}, "configs": {"search_events": {"enabled": true}}}
```

A denylist starts with everything on. Since `enabled` already defaults to `true`, it needs no `default_config` and simply switches unwanted tools off:

```json
{"type": "mcp_toolset", "mcp_server_name": "google-calendar-mcp", "configs": {"delete_all_events": {"enabled": false}}}
```

A tool that you don't name is disabled in the first and enabled in the second.